A wedding photographer skims a finished quote between shoots and types, "Looks good." He isn't sure whether that reply has just sent it to the couple for signature.

Under the proposal-builder skill in Anthropic's Small Business plugin, it should not have. The skill's gotchas file lists routing a proposal to DocuSign because the owner said it looked good as a mistake. Before sending, Claude is told to state what will happen: the recipient, the total, the routing, and what fires on acceptance. It then waits for a yes on that specific action. The file's reason is that a priced proposal commits money, calendar and reputation, and it cannot be recalled once the customer has read it. This matches the plugin README, which says that every skill pauses before acting and that nothing sends, posts or gets paid without the owner's say-so.